**Where Claude Opus 5.6 can be called**

"Which providers can we list?" asks the product manager of a warehouse-scheduling tool, who is writing a dropdown that lets each customer pick where model calls are sent.

For Claude Opus 5.6 the dropdown can hold six entries:

- Claude API
- Amazon Bedrock (bedrock-runtime)
- Claude Platform on AWS
- Claude Models on Google Cloud (Google managed)
- Claude Models on Google Cloud (Anthropic managed)
- Microsoft Foundry

AWS and Google Cloud each appear twice, so labels such as "AWS" or "Google" alone would be ambiguous. The Microsoft Foundry entry deserves a help note, because Claude Opus 5.6 there requires the **Hosted on Anthropic** hosting option. Customers who choose a cloud platform should also check the model-specific data retention requirements first, since Claude Opus 5.6 requires 30-day data retention unless the organization is eligible to use it with zero data retention.